`%TEMP%`, `%TMP%` and `%LOCALAPPDATA%` are per-command scratch under the experimental MXC backend of the Anthropic Sandbox Runtime (srt) on Windows. MXC points them at a folder of its own for each command and deletes it when the command ends. A file written there is not seen by the next command or on the host. Caches kept under `LOCALAPPDATA`, such as those of npm, pip and similar tools, do not persist between commands. The host's own temp folder is still writable by its full path.